**Carrying deadlines through student turnover and review**

Students in a law school clinic turn over every semester, so the active deadlines on a departing student's cases have to reach the next student. In the legal-clinic plugin of anthropics/claude-for-legal, `/semester-handoff` finds them and writes them into every handoff memo. For a single case, `/status` shows what is coming up. Where a clinic has turned on formal review, items close to their cutoff move up in `/supervisor-review-queue`. Both the handoff and status skills get their dates from `~/.claude/plugins/config/claude-for-legal/legal-clinic/deadlines.yaml`, the ledger of the `/deadlines` skill.